A freelance developer is prototyping a spoken-question helper for a client's bakery. The example code talks to two different companies' services, and he is unsure which credentials to get and where to put them.

The ElevenLabs <> Claude cookbook in Anthropic's claude-cookbooks repository needs two API keys, since it combines ElevenLabs' speech processing with Claude's responses. The ElevenLabs key comes from elevenlabs.io/app/developers/api-keys, and the Anthropic key comes from console.anthropic.com/settings/keys. Both go in a file named `.env`, which he creates by copying the provided example:

```bash
cp .env.example .env
```

He then edits `.env` and sets the two variables, `ELEVENLABS_API_KEY` and `ANTHROPIC_API_KEY`, replacing the placeholder values with his own keys:

```
ELEVENLABS_API_KEY=your_elevenlabs_api_key_here
ANTHROPIC_API_KEY=sk-ant-api03-...
```